**Operating an embedded remote desktop or virtualized list**

A remote-desktop surface embedded in a webpage, or a heavily virtualized list, frequently gives the accessibility tree nothing useful to tag. The same goes for embedded video, canvas-drawn interfaces and cross-origin iframe contents. Using the Claude API's browser use tool, a supported model like `claude-sonnet-5-5` looks at such content as images and sends pixel positions, leaving your application to resolve the frame under each position. The members involved are `screenshot` and `zoom`, followed by clicks whose target has `"type": "coordinate"`.